Returning `DIRECT` for Microsoft sign-in, SharePoint, and `*.svc.ms` is the fix for an `egressProxyPacUrl` script whose proxy can't carry those hosts. The reason dates from 2027-01-05: for scripts that already sent Microsoft Graph direct, the script's answers started to govern the remaining hosts too. That behavior belonged to the Microsoft 365 connector built into Claude Desktop, changed in v20.24353.0.